The chat tool on the Claude Help Center page titled "Designated Point of Contact for Users in the EU" lets people in the European Union open a support inquiry with Anthropic. A user of Anthropic's services who is in the EU visits that page and starts the inquiry from the chat tool there. The same tool is Anthropic's single point of contact for EU users under the DSA.